An internal reviewer working through a long list of transactions has stopped on the third screen of results and wants to hand a colleague a link that opens right there, with more rows showing at once.

TRES Finance ledger URLs control this with two integer parameters, `page` and `pageSize`. The tres-ledger-link skill in the TRES Finance plugin for Claude Code says when to write them: `page` is omitted when it is `1`, and `pageSize` is omitted when it is `20`, the default. This fits the skill's general view that the dashboard fills in defaults and extra parameters just add noise. A link to page 3 at the default size needs only one parameter, and `pageSize` joins it when the size differs from 20:

```
?page=3
?page=3&pageSize=50
```